**What exactly gets validated when I update the plugins on a Claude Tag Bundle?**

Only the added plugins, meaning those the Bundle doesn't hold yet. Plugins that are already in it go unchecked. Each added one is tested against eight conditions: owner, marketplace, approval, content scanning, group settings, plugin setting, marketplace default and skills.

The outcome is all or nothing. If a single added plugin fails, Update Bundle Plugins returns `400` with `plugin_not_available` and stores nothing, so removals and other additions in that request don't take effect either. Separately, an organization with restricted changes might not be able to add any plugin. These rules belong to the Claude Tag API, a beta available to Claude Enterprise organizations only.